`/clear` and `/compact` are the two Claude Code commands that Lydia Hallie's article "Maximizing the value of your Claude Code sessions" recommends for keeping context short: `/clear` when starting something new, `/compact` when the earlier part of the same task is done. Each turn re-reads all the turns before it, so one long session costs more than the same work split over a few short ones. The article adds that `/rename` should come before `/clear` if the session will be wanted later, and that `/compact` can be told what to keep, or given a "Compact instructions" section in `CLAUDE.md` when that never varies.